The engineering director at a weather-forecasting service wants a Monday email showing how the developers use Claude Code. A junior engineer's first attempt is a survey form, which half the team ignores, so the numbers mean little.

Claude Platform has a programmatic answer: the Analytics APIs report on Claude Code use. A scheduled job can call them and put the results in the email, with no survey involved.

The steps follow the usual order for administering Claude from code. The engineer gets a credential first, an Admin API key or token, and then calls the API for the job. The Analytics APIs cover either Claude Code use or how people use Claude in Claude Enterprise, and this email needs the Claude Code reporting. Token usage and cost reports come from a separate API, the Usage and Cost Analytics API.